Waiting for a result event is not enough to retire tool calls made by subagents in Claude Managed Agents (beta), as a server-side close may appear on the session stream as nothing more than a thread status change. The TypeScript reference loop watches two such events. A terminated thread (`session.thread_status_terminated`) always loses its tracked calls. An idle thread (`session.thread_status_idle`) loses them too, except when its `stop_reason.type` equals `requires_action`. Calls are matched to the thread by comparing `session_thread_id`.